Only organizations that handle no protected health information (PHI) receive access when they accept the terms, and this holds on three platforms: Claude Platform, Claude Platform on AWS, and Claude Models on Google Cloud (Anthropic managed). Signing a Business Associate Agreement (BAA) with Anthropic creates no exception. On the other two platforms, Amazon Bedrock and Claude Models on Google Cloud (Google managed), access is not currently offered with a BAA. These are the health data conditions of Enterprise Frontier Safeguards (EFS), which is in beta.